**Q: How do I install the Telegram or Discord plugin so that it works in every project, and how do I know it finished?**

Both are channel plugins for Claude Code, a research preview feature that pushes chat messages into a running session, and both require Bun. Run `claude` in your terminal, then paste the matching command at the Claude Code prompt.

For Telegram:

```
/plugin install telegram@claude-plugins-official
```

For Discord:

```
/plugin install discord@claude-plugins-official
```

A panel opens. Select **Install for you (user scope)** to have the plugin in all your projects. The install is done when `Plugin is now active.` appears. You still need to configure the bot token and restart Claude Code with the `--channels` flag before messages reach the session.